**Keeping a rule for Claude's browser traffic current**

A firewall rule meant to admit or recognize traffic from Claude's hosted browser depends on addresses that may differ from one point in time to another. An administrator maintaining that rule should take its values from the published list and not treat them as permanent. The list is located at https://claude.com/.well-known/sail, and the hosted browser's addresses are the ones under `Claude-Agent`.